**Setting identity, workspace, scope and lifetime for an EKS workload**

Matching a token's claims is only part of a Workload Identity Federation rule for EKS on the Claude API. The Anthropic service account that the pod maps to goes in `target`, written as `{"type": "service_account", "service_account_id": "svac_..."}`. The workspace goes in `workspace_id` (`wrkspc_...`). An OAuth scope such as `"workspace:developer"` belongs in `oauth_scope`, and a token lifetime such as 3600 seconds belongs in `token_lifetime_seconds`. The registered cluster issuer is referenced through `issuer_id` (`fdis_...`), and a label like `prod-inference` fills `name`. All of these sit next to the `match` block.